Internal use is the scope of any approval that a company obtains from Anthropic through a vendor's link for Claude requests sent through that vendor. The approval covers the company's own internal use and nothing more, and the application in the Verification Portal asks the applicant to confirm this. Enterprise Frontier Safeguards (EFS, in beta) carries a similar general rule: it is limited to an organization's internal use unless Anthropic approves the company to offer EFS to its customers.